**A sign-off form for sharing an Agent Skill with a team**

A team that passes Agent Skills among its members can base its sign-off on Anthropic's pre-sharing checklist. An Agent Skill is a directory containing `SKILL.md` plus any reference files and scripts. The form below keeps the checklist's three groups and turns a selection of its items into questions. It supplements the full checklist and does not replace it.

**Core quality** (description, length, structure, wording)

- How many lines long is the `SKILL.md` body? For optimal performance the count should be under 500.
- If the material runs longer, has it been split into separate files by progressive disclosure, so that Claude opens each file only when needed? Do the file references stop at one level deep?
- Is each concept called by the same term from beginning to end?
- Are the examples concrete, or do some remain abstract?
- Does every workflow have clear steps?

**Code and scripts** (error handling, dependencies, paths, validation)

- Which operations are critical, and what validation or verification step covers each one?
- Which tasks are quality-critical, and where is the feedback loop for each?

**Testing** (evaluations, models, real usage, team feedback)

- Apart from the evaluations, in which real usage scenarios was the Skill tried?
- Has team feedback been incorporated? This item holds only where applicable, so "not applicable" can be a valid answer.

As an illustration, an author whose Skill updates PDF form fields in bulk might answer the validation question by pointing to a `changes.json` plan file that a script validates before any change is applied.